Rosa runs a four-person agency that buys ads for local businesses on Google, Meta and TikTok. Her week is a loop of checking accounts each morning, watching budgets and assembling Friday reports, and her numbers already live in Whatagraph. She wants to know whether Claude has something ready-made for that routine.

The Claude marketplace lists a plugin called Whatagraph Marketing, which provides marketing playbooks that run on a user's Whatagraph data. According to its listing, it covers daily checks, pacing, weekly reports, tracking checks, a sweep across every client, live shareable reports, scheduled checks and approved campaign edits. The channels it names are Google Ads, Meta, GA4, LinkedIn, TikTok and more, so Rosa's three are included. To get it, she opens its marketplace page and chooses "Add to Claude".